Suppose an agent in Claude Managed Agents (beta) produces a report during a session and you want a local copy. Over raw HTTP, you first ask `/v1/files` which files belong to that session, and you then fetch the content of each by file ID. The files available this way are those the agent wrote to `/mnt/session/outputs/`.

```bash
curl "https://api.anthropic.com/v1/files?scope_id=$SESSION_ID" \
  -H "x-api-key: $ANTHROPIC_API_KEY" \
  -H "anthropic-version: 2026-10-21" \
  -H "anthropic-beta: managed-agents-2026-04-01"

curl "https://api.anthropic.com/v1/files/$FILE_ID/content" \
  -H "x-api-key: $ANTHROPIC_API_KEY" \
  -H "anthropic-version: 2026-10-21" \
  -o downloaded_file.txt
```